**I've got a claude.ai chat I keep coming back to, and one of my connector's tools keeps failing in it. The vendor says the tool only runs "as a task." Did I break something?**

Probably not. The vendor means an MCP task, a long job that the connector's MCP server runs on its own side. Not every existing claude.ai chat has MCP tasks, so a tool that works only as a task can fail in an older conversation. Open a new chat and try it there. The same advice applies when the failure happens in a Cowork session: start a new one. Should the tool also fail in the new chat or session, run it from a Claude Code terminal session.